A finished valuation summary is meant to cover four areas: the comparable companies (peer group, median EV/EBITDA and EV/Revenue with their ranges), the base-case discounted cash flow valuation (implied share price, current price, implied upside), a cross-check against peers, and key assumptions (revenue CAGR, terminal EBITDA margin, WACC, terminal growth). The cross-check block below contains sample numbers only:

```
Valuation Cross-Check:
- DCF Implied EV/EBITDA: 13.2x (vs peer median 12.5x)
- DCF Implied P/E: 22.4x (vs peer median 20.1x)
- Terminal Value: 62% of EV (within normal range)
```

This layout is the example template in the DCF command of the financial-analysis plugin in Anthropic's anthropics/financial-services repository.